**Can the Compliance API show me people asking to join our organization, and what happened to those requests?**

Yes. The Compliance API activity feed, `GET /v1/compliance/activities`, has activity types for join requests. `org_join_request_created` is written when a user requests to join an organization. `org_join_request_dismissed` marks an admin dismissing a request, and `org_join_requests_bulk_dismissed` marks an admin dismissing requests in bulk (note the plural "requests" in that name). `org_join_request_instant_approved` means a request was instantly approved, and an admin's approval appears as `org_join_request_approved`. You can narrow the feed to these with the `activity_types[]` query parameter, which cannot be combined with `exclude_activity_types[]`.

```
GET /v1/compliance/activities?activity_types[]=org_join_request_created&activity_types[]=org_join_request_dismissed
```